**Embedded C++ team wanting to talk to Claude: which SDK guide loads?**

*Our firmware tooling is all C++. If I type `/claude-api` in Claude Code, will it pull up a C++ client guide?*

It won't, because C++ is not among the languages of the `claude-api` skill, the open-source Agent Skill that gives Claude reference material for the Claude API. Its eight languages are Python, TypeScript, C#, Go, Java, PHP, Ruby and cURL. C++ belongs to the unsupported group along with Rust and Swift, and for those the skill provides cURL/raw HTTP examples in place of SDK documentation. Expect Claude to show the requests at the HTTP level, which you then reproduce in your C++ code.